# How to move Claude API telemetry destination code off the beta

A telemetry destination tells the Claude API which OTLP endpoint should receive its OpenTelemetry spans and how to authenticate with it. The API that manages destinations was once a beta, selected by the header `anthropic-beta: telemetry-destinations-2026-08-11`. Requests that still send this header keep working, including requests from the SDK and CLI versions released during the beta, and their responses keep the beta's field names.

**Step 1: Stop sending the header.** If you write HTTP requests yourself, remove it. If you use the Anthropic SDK or the CLI, upgrade and move your calls out of `beta`. In the Python SDK, creating a destination outside `beta` uses `client.organization.telemetry_destinations.create`.

**Step 2: Rename the fields that you read.**

| Beta name | Name without the header |
| --- | --- |
| `delivery_health.last_error` | `delivery_health.traces.last_error` |
| `delivery_health.last_success_at` | `delivery_health.traces.last_success_at` |
| `delivery_health.last_error_at` | `delivery_health.traces.last_error_at` |
| `id` in a delete response | `telemetry_destination_id` |

Ship these renames together with the upgrade. The upgraded SDK and CLI still have methods under `beta`, but those methods send no header, so they return only the new names. Leaving your calls under `beta` doesn't preserve the old response shape.

**Step 3: Update your span queries.** Look in your observability platform for queries that take a compaction's model or token usage from `anthropic.compaction` spans. Point them at the `anthropic.model_request` spans that sit under those compaction spans.